**How to invoke the skills in the Hugging Face Skills plugin**

Hugging Face Skills is a Claude marketplace plugin for doing Hugging Face work from Claude Code. These steps cover what to have ready and how to call its skills.

**Step 1: Arrange authentication.** You need a Hugging Face account with an HF_TOKEN, which the plugin requires in order to authenticate.

**Step 2: Describe the task in natural language.** The plugin's skills can be invoked with ordinary prompts. Its marketplace listing gives four examples:

- "Train a model on my dataset using SFT"
- "Create a new dataset for instruction tuning"
- "Run evaluations on my model and update the model card"
- "Query this Hugging Face dataset with SQL"

**Step 3: Use a slash command for training, datasets or benchmarks.** The listing names three commands:

```
/hugging-face-model-trainer
/hugging-face-datasets
/hugging-face-evaluation
```

The first, `/hugging-face-model-trainer`, fine-tunes LLMs (large language models) on cloud GPUs. The second, `/hugging-face-datasets`, manages datasets. The third, `/hugging-face-evaluation`, runs benchmarks.

**Step 4: Name a training method when you train.** The first example prompt specifies SFT, which is one of four methods that the model training skill covers. The other three are DPO, GRPO, and Reward Modeling.

The example prompts and the commands address the same areas of work. The SFT prompt concerns training, the instruction tuning and SQL prompts concern datasets, and the model card prompt concerns evaluation.